**Got a succeeded batch result in Go. How do I pull out Claude's text?**

In the Anthropic Go SDK, a successful request from the Claude Message Batches API appears as an `anthropic.MessageBatchSucceededResult`, and the response sits in its `Message` field. The content is a list of blocks, so range over it and assert each block to `anthropic.TextBlock`:

```go
switch r := result.Result.AsAny().(type) {
case anthropic.MessageBatchSucceededResult:
    for _, block := range r.Message.Content {
        if text, ok := block.AsAny().(anthropic.TextBlock); ok {
            fmt.Printf("[%s] %s\n", result.CustomID, text.Text)
        }
    }
}
```

`result` is one item from the `ResultsStreaming` loop. The `ok` check passes over blocks that aren't text, and `.Text` holds the string.